**Q: Setting aside the automation and feature flag tools, what else is in the CloudBees Unify MCP Server's tool list?**

Seven more tools appear on the Claude marketplace listing for the CloudBees Unify MCP Server, a connector between AI agents and the CloudBees Unify DevSecOps platform. Controllers have two, `controllers_list` and `controllers_data_get`. Endpoints also have two, `endpoint_add` and `endpoint_list`. The last three are list tools for actions, branches, and extensions: `actions_list`, `branches_list`, and `extensions_list`. These sit alongside the tools prefixed `automation_` and `flag_`, and tool access can be scoped per request so that an agent receives only the tools relevant to its task.